A technical lead at a machinery supplier plans a service that produces long maintenance manuals with Claude Opus 5.5. Remembering older projects capped at 4096 tokens, he has sketched a loop that requests the manual in pieces and glues them together.

That loop is probably unnecessary. Current models in the Claude API (Claude Opus 5.5, Claude Sonnet 5.5, Claude Fable 5.1 and Claude Haiku 5.5) accept much larger values for `max_tokens`, the request parameter that caps a reply's length, up to 128K output tokens. A single request usually suffices, so the first step is to set `max_tokens` high enough for the manual.

If a response is still cut off, its `stop_reason` is `max_tokens`. He then continues with a new user turn such as "Continue exactly where you left off." Ending the request with an assistant message is not an option, because these models return a 400 for it.